# Design note: why the Python Agent SDK won't run `.bat` or `.cmd` files

**Context.** The Python Claude Agent SDK (`claude-agent-sdk`) runs the Claude Code CLI as a subprocess. With no `claude` executable to be found, connecting fails with `CLINotFoundError`. Windows adds another outcome, in which the SDK does have a path but the path leads to a batch script.

**Behavior.** If the CLI path in use ends up being a `.bat` or `.cmd` file, the SDK stops with a `CLIConnectionError` that begins `Refusing to execute batch script`. The `claude.cmd` shim, the small batch script that an npm install creates, falls under this rule.

**Rationale.** The error doesn't indicate a broken install. It is intentional security hardening. To run a batch script, Windows rewrites the spawn as a `cmd.exe /c` invocation. At execution time `cmd.exe` parses the entire command line again, which means a value passed as a CLI argument can be executed as an injected command. Escaping the arguments isn't a way out, since there is no reliable escaping for `cmd.exe`.

**Impact on users.** Most Windows installs are unaffected because of the order in which the SDK chooses a CLI. The bundled CLI comes first, and the Windows x64 wheel carries its own `claude.exe`. A discoverable native `claude.exe` comes second. A batch shim is considered only after both.

**History.** Versions of `claude-agent-sdk` earlier than 0.2.124 had no such check. They spawned batch scripts through `cmd.exe`.